The video-sdk/web skill, part of the partner-built Zoom plugin for Claude in the anthropics/knowledge-work-plugins repository, has a quick-reference entry titled "Video not showing". Its advice for a Zoom Video SDK for Web app is to use `attachVideo()` and check the SDK's events. According to the skill, `attachVideo()` returns a VideoPlayer element that the app appends to the DOM. The entry links to `examples/video-rendering.md` for the details.